The multi-segment Seedance 2.0 R2V workflow in the QuickDesign CLI skill keeps one voice across a video. Claude generates segment 1 alone with native audio and extracts its sound with ffmpeg. Once the user has approved segment 1, segments 2 to N render in parallel, each given that audio through `--reference-audio`.

```bash
quickdesign video generate --provider seedance --reference-image seg1.png \
  --duration 12 --aspect-ratio 9:16 --resolution 1080p \
  -p '...' -o seg1.mp4 --wait
ffmpeg -y -i seg1.mp4 -vn -acodec libmp3lame -q:a 2 seg1-audio.mp3
quickdesign video generate --provider seedance \
  --reference-image seg2.png --reference-audio seg1-audio.mp3 \
  --duration 12 --aspect-ratio 9:16 --resolution 1080p \
  -p '...' -o seg2.mp4 --wait &
```